**Method and path for Get Tunnel Certificate?**

Admin API, MCP tunnels. Need the HTTP verb and URL for fetching one cert.

**Answer:** It is a GET request with the tunnel ID and the certificate ID both in the path:

```
GET /v1/organizations/tunnels/{tunnel_id}/certificates/{certificate_id}
```

That route belongs to the Claude Admin API and returns one certificate registered on the named tunnel. It is marked deprecated and is due for removal after a migration window. Until then, existing integrations can go on calling it with the `anthropic-beta: mcp-tunnels-2026-05-19` header and the `org:manage_tunnels` scope, while new work belongs on `/v1/tunnels` on the Claude API.